**Lowering spend on recurring document questions**

Engineers keep asking an agent about the same archive of design documents, and the cost of those questions adds up. An approach demonstrated for Claude Managed Agents (beta) reduces it: distill the archive once into a wiki of its knowledge, then serve later questions from that wiki for a fraction of the cost. Anthropic publishes this as the knowledge wiki quickstart, at `managed-agents/knowledge-wiki` in `anthropics/claude-quickstarts`.